Before connecting a new automation, a backend developer at a travel agency wants to see what permissions come attached to the access tokens that each rule hands out.

The field to read is `oauth_scope`, found on every item of the `anthropic_federation_rules` data source in the Anthropic Terraform provider (public beta). A federation rule accepts tokens from an issuer and mints an access token in exchange, and `oauth_scope` holds the OAuth scopes granted on that minted token. It is a single String, with multiple scopes separated by spaces, rather than a list. The attribute is read-only in the data source.

```hcl
data "anthropic_federation_rules" "all" {}

output "scopes_by_rule" {
  value = { for r in data.anthropic_federation_rules.all.items :
    r.id => r.oauth_scope }
}
```

To handle the scopes one at a time, he splits the string on spaces.